**Q: Under what condition can I pick a Claude turn back up after the API cut it short on time?**

The stop reason you're describing is `server_timeout`, which is in beta. The Claude Messages API returns it when it ends a request at or before that request's server timeout, and it applies to requests with Resumable Messages enabled. Resumable Messages is the beta feature that lets a single turn span several requests.

Handle it in two parts. First, regard the output you received as truncated rather than final. Second, look at `stop_details.resumption` in the response: if it has the type `available`, resume the turn. Check that type before attempting a resume, since `available` is the condition for doing so.